# The agentic loop in the Claude Agent SDK

An agent built with the Claude Agent SDK, in Python or TypeScript, starts from one function: `query`. Calling it creates the agentic loop, the repeating cycle in which Claude thinks, calls a tool, observes the result and decides what to do next.

`query` accepts two inputs. The `prompt` states the job you want Claude to do, for example reviewing a file for bugs that would cause crashes. You describe the task, and Claude works out from it which tools to use. The `options` configure the agent. Under their TypeScript names, they include `allowedTools`, `permissionMode`, `systemPrompt` and `mcpServers`, and there are more beyond these four.

What comes back from `query` is an async iterator. Python code reads it with `async for`, and TypeScript code reads it with `for await`, so messages stream in while Claude is still working. Each pass through the loop delivers one message, which can be any of these:

- Claude's reasoning
- a tool call
- a tool result
- the final outcome

The loop stops in one of two situations: Claude has finished the task, or it has hit an error.

Your program has a small share of the work. Orchestration, tool execution, context management and retries are all handled by the SDK, and your code consumes the stream of messages. This is the distinguishing trait of the Agent SDK: Claude executes tools directly instead of asking you to implement them. When an agent needs to see a file, the `Read` tool runs as part of the loop, and you write no file-reading function for it.